Marguerite is the owner of her engineering consultancy's Claude Team plan. She keeps a short list of approved tools and would like to find a switch that stops staff from using their Claude accounts to log in anywhere else, or at least an allowlist limited to those tools.

No such control exists. For signing in to other apps with Claude, which is in beta, owners on Team and Enterprise plans can't turn the feature off, and they can't limit which apps users sign in to. What Marguerite can count on is the scope of the sign-in: an app doesn't get chats, projects, files, or memory, and it can't use or bill her plan. If she wants single sign-on (SSO) required inside a given app, she sets that in the app's own admin settings.